A platform engineer at a logistics company wants a dashboard that shows how often Claude Code's guardrails step in for the company's developers. So far he has relied on colleagues posting screenshots whenever an action gets blocked or asks for approval.

Claude Code reports these moments through OpenTelemetry, the open standard for exporting telemetry. Release 2.1.307 (October 21, 2026) added an event named `claude_code.safety_event`. One event is emitted for each tool call that was stopped, prompted or sent back by any of these five controls:

- a permission rule
- auto mode
- a safety check
- a hook
- the sandbox

The engineer can build his dashboard on `claude_code.safety_event` in his telemetry data. Developers need to run 2.1.307 or later, which `claude --version` confirms.